A 50% saving is what Anthropic advertises to developers who send Claude a large number of requests and have them processed asynchronously. The Claude Platform feature behind that figure is batch processing, which is meant for high request volumes and runs them at a lower cost.